**Every time I open Claude Code I have to tell it again that we use pnpm and that tests run before commits. Where do I write this down once?**

Put it in CLAUDE.md. That file is where Claude Code stores project context, conventions and instructions, and it loads at session start, so Claude sees it in every conversation. Your rule could read:

```
Use pnpm, not npm. Run tests before committing.
```

Claude reads CLAUDE.md files from your working directory and the directories above it. It discovers nested ones under your working directory as it works with files there. Because the content stays in every request, keep CLAUDE.md under 200 lines and move reference material into skills, which load on demand.